**Q: Local plugin marketplace in Claude Code: do I point `marketplace add` at the folder or at a file?**

Either works, within limits. A marketplace is a catalog of plugins, and when you add one from a local path, Claude Code accepts two things:

- a directory that contains `.claude-plugin/marketplace.json`
- a path to a `.json` file

Any other kind of file is refused with this message:

```text
File path must point to a .json file (marketplace.json)
```

If you see that error, the path you passed ends at a file that isn't `.json`. Pass the marketplace's directory, the one holding `.claude-plugin/marketplace.json`, or pass the path to the JSON file itself.